**Confirming BAA coverage before sending PHI**

To learn whether a Business Associate Agreement (BAA) covers a Claude API feature, neither a zero data retention (ZDR) rating nor a successful response is enough. A feature can qualify for ZDR, run unblocked under a ZDR arrangement, and still be uncovered, as the web fetch tool is ("Yes" for ZDR, "No" for HIPAA). Besides the feature eligibility tables, the reference to consult before any protected health information (PHI) is sent is the HIPAA Implementation Guide.